**How do I know whether a cost drop in my Claude eval is real or just luck?**

Decide that before you start changing anything. In an eval-driven search for a cheaper configuration of a Claude-powered app, the first job is to set a noise bar: a number that says how large a difference must be before you believe it. You get the number by running your current, unchanged configuration through the eval several times and seeing how much the results move between repeats. Do this ahead of round 1, the first round in which you test a change to the prompt, model or effort. A later delta that falls under the bar does not count as a result.